**I went looking for a "tool" role to send results back to Claude from Go. Which message type carries them?**

A user message carries them. In a manual tool loop with the Claude Go SDK, you collect every `tool_result` block produced for one response and send them together in a single user turn. `anthropic.NewUserMessage` is variadic, so you can spread the slice straight into it:

```go
toolResults := []anthropic.ContentBlockParamUnion{}
// append one anthropic.NewToolResultBlock(...) per tool call

if len(toolResults) == 0 {
    break
}
messages = append(messages, anthropic.NewUserMessage(toolResults...))
```

The line is the same whether the response held one tool call or several. The length check covers the rare `tool_use` stop that contains no call, where an empty user message must not be sent.